Counting dots in a long token string and decoding pieces by hand is how a developer of a restaurant-review digest has been debugging its Claude API login. The service runs on a virtual machine, where spiffe-helper keeps the token in a file.

That token is a JWT-SVID, the short-lived JSON Web Token from Idira Secure Workload Access (SWA) that Workload Identity Federation exchanges for an Anthropic access token. One local `jq` command prints the claims that matter. Run it as the workload's user (in Kubernetes, through `kubectl exec` in the application container):

```bash
jq -rR 'split(".")[1] | gsub("-";"+") | gsub("_";"/") | @base64d | fromjson
 | {iss, sub, aud, lifetime: (.exp - .iat)}' "$ANTHROPIC_IDENTITY_TOKEN_FILE"
```

The output gives the issuer (`iss`), the SPIFFE ID (`sub`), the audience (`aud`) and the lifetime in seconds. `ANTHROPIC_IDENTITY_TOKEN_FILE` holds the file's path. Keep the token out of web-based decoders, since it is a live credential.